**Runbook: checking, updating and selecting versions of the `ant` CLI**

Use this runbook to maintain `ant`, the terminal client for the Claude API, on a team's machines.

**Procedure 1: confirm the installation**

```bash
ant --version
```

Run this check after any of the procedures below.

**Procedure 2: install on a new machine**

The curl installer covers macOS, Linux and Windows Subsystem for Linux (WSL):

```bash
curl -fsSL https://platform.claude.com/install/ant.sh | sh
```

Mac users who prefer Homebrew have a second route:

```bash
brew install anthropics/tap/ant
```

**Procedure 3: update a curl installation**

Repeat the curl command from Procedure 2. Running the installer again is how a copy installed with curl gets updated.

**Procedure 4: install a chosen release**

1. Pick a version from the GitHub releases page at github.com/anthropics/anthropic-cli/releases.
2. Append that version to the curl installer after `sh -s`. This example selects 2.24.0:

```bash
curl -fsSL https://platform.claude.com/install/ant.sh | sh -s 2.24.0
```

**Procedure 5: build from source**

1. Make sure that the machine has Go 1.26.11 or later, which the source install requires.
2. Run the install:

```bash
go install github.com/anthropics/anthropic-cli/v2/cmd/ant@latest
```

3. Look for `$(go env GOPATH)/bin` in `PATH`, because that directory receives the binary. If it is absent, add it:

```bash
export PATH="$PATH:$(go env GOPATH)/bin"
```